**Q: I fixed one script in my custom Agent Skill, so I figured I'd send just that file as the new version and the Claude Skills API would merge it in, like a git commit. Right?**

It doesn't merge. Each version of a custom Agent Skill is a complete snapshot of the Skill, never a delta against the previous one. Any file you leave out of the upload is missing from the new version, because nothing carries over. Send the whole file set every time, including `SKILL.md` and the files you didn't touch. In the Anthropic Python SDK, uploading the directory handles that:

```python
from anthropic.lib import files_from_dir

client = anthropic.Anthropic()

new_version = client.skills.versions.create(
    skill_id="skill_01AbCdEfGhIjKlMnOpQrStUv",
    files=files_from_dir("financial_skill"),
)
```